"What drives it" is a set of bullets in the Summary of a report from Clinical Trial Forecast, a skill in Anthropic's anthropics/life-sciences repository. The skill's style guide makes each bullet 2–4 full sentences. A bullet says what the quantity is, what evidence pins it (named trials with their numbers) and what it does to the answer (the range). Compressed clauses, parenthetical number stacks and " — " chains are forbidden there. Condensing must not buy length by turning sentences into fragments.